Sofia is pausing work on her travel-planning plugin for a few months and would rather it not appear in the Claude directory while nobody is maintaining it. She expects to come back to it and has started an email asking Anthropic to take it down.

For a plugin, she can do this herself in the developer portal at claude.ai/directory/manage. She opens the plugin and selects **Delist plugin**, which is available from the plugin's menu and from its **Settings** tab.

When she's ready to return, she selects **Relist plugin** on the **Settings** tab. That action asks the directory to restore the listing.

Email is the route for a different kind of listing: a connector is removed from the directory by writing to `mcp-review@anthropic.com`.